**Similarweb plugin for Claude: about two dozen tools, all "get-" something. Correct?**

Close on the count and right on the naming. The Similarweb plugin's listing in the Claude marketplace shows 22 tools, and every one of their names starts with the prefix "get-". Going by their names, the tools cover four subjects: websites, pages, segments, and apps. One example of each is `get-websites-traffic-sources` for websites, `get-pages-popular-pages-agg` for pages, `get-segments-traffic-sources` for segments, and `get-app-app-store-rank` for apps. Website tools make up most of the list, while pages, segments, and apps have two tools each.